Communication between the chatbot application and its document tools runs both ways in the MCP project of the Claude Academy course "Claude with Google Cloud's Vertex AI". On one side is the application's own server, and on the other is a separate MCP server that provides tools for reading and updating documents. The piece that connects them is held inside the application's server, and it is the MCP client.